**Overtriggering on Claude 4.6 models**

Overtriggering is what can happen when a Claude 4.6 model meets prompt text written to push an earlier model harder. Claude 4.6 models are more proactive, so instructions to be more thorough or to use tools more aggressively may be acted on more than the developer intended. Such text is called anti-laziness guidance. It was needed for previous models, and the migration step is to reduce it when the prompt moves to a Claude 4.6 model.